**Q: Quick check: participants in a Tracy AI Interviewer interview each get their own private link, sent from a Qode address?**

Correct. With Tracy AI Interviewer, Qode's AI interviewer plugin in the Claude marketplace, each participant gets a private link by email, and the sender address is tracy@qode.world. If you let participants know ahead of time that an invitation is coming, that is the address to tell them to look for. Before anything is sent, Tracy AI Interviewer shows the host a preview of who will receive what and waits for the host to confirm.